**Retry unchanged, then without earlier thinking**

This pair of Claude Code retries can follow a gateway `400` or `422` whose error body Claude Code doesn't recognize, on a request that carried `thinking` or `redacted_thinking` blocks from earlier turns. The LLM gateway's log shows:

1. The same body again, in case the error was transient
2. The same body without those blocks, sent only if the first retry draws another unrecognized `400` or `422`

The second retry tests whether the gateway rewrote the upstream provider's error body for a rejected thinking signature.